The website redesign that Priya leads began with five deliverables and keeps acquiring more. Each Friday she copies figures and updates by hand from her team's different tools into one document, trying to work out what matters most and what could be cut.

Claude, the AI assistant made by Anthropic, can help with this kind of growing project. A person can use Claude to pull in data from the tools their team uses, see what to prioritize, and narrow the project's scope. Priya can chat with Claude about the redesign, bring in her team's data, and work through which pieces deserve attention first. If she wants to learn how to collaborate with Claude this way, the Claude 101 course on Claude Academy teaches working with it directly or in tools she already uses.